**Q: I'd rather not trust a canned list. If I wanted to rebuild the workshop's difficulty-stratified tau2-bench task subset myself, how would I go about it?**

The eval-audit-and-sweep skill from the Picking the Right Model workshop gives a three-step procedure. First, run Haiku with thinking turned off on all 50 tau2-bench airline tasks a few times; the sweep's Haiku model is `claude-haiku-4-5`. Second, bucket the tasks by pass count, so that tasks Haiku passed the same number of times land together. Third, sample across the buckets. The workshop's own 20-task list was ranked by Haiku's pass rate over 3 trials. Once you have your IDs, pass them to tau2 with `--task-ids`.